**Q: Going by the naming pattern, the getter for `IMeetingEncryptionController` in the Zoom Meeting SDK should just be "GetMeeting" plus the feature name. Is it?**

It isn't. The getter is `GetInMeetingEncryptionController()`, with "In" before "Meeting". The singleton hierarchy guide in the Zoom plugin (anthropics/knowledge-work-plugins) lists this cross-platform controller as the one that reports E2E (end-to-end) encryption status.

The other cross-platform utilities fetched from the meeting service are named more predictably. `IMeetingReminderController` comes from `GetMeetingReminderController()` and handles meeting reminders and notifications. `IMeetingConfiguration` comes from `GetMeetingConfiguration()` and covers meeting behavior configuration. `IListFactory` comes from `GetListFactory()` and is a factory for creating SDK list objects.